**`usage` and `totalTokens` in the `Agent` tool result**

`usage` and `totalTokens` appear on the `completed` output of Claude Code's built-in `Agent` tool, which Python Agent SDK code reads from `UserMessage.tool_use_result`. Despite the word "total", neither value covers the subagent's whole run. Claude Code fills both from the final API request the subagent made. `totalTokens` is an integer token count, and `usage` is a dictionary with keys such as `input_tokens` and `output_tokens`.

```python
{
    "totalTokens": int,  # final API request only
    "usage": {
        "input_tokens": int,
        "output_tokens": int,
        # ...
    },
}
```